**Q: We've used group mappings for role assignment in Claude Enterprise for a while. How do I move Engineering's IdP group over to custom roles?**

Because your organization already has group mappings enabled, you migrate through them:

1. Go to Organization settings > Organization and access.
2. In the role mappings section, assign the identity provider (IdP) groups you want governed by custom roles to the "Custom" role.
3. Save your changes.

Members of those IdP groups are migrated to "Custom" on the next sync. Do this only after custom roles and groups are set up and every member is covered, because members moved early lose access to all governed features. This path is only for organizations already using group mappings; others should use the bulk assignment tool.